Midway through a playtest review at a small game studio, someone asks through the app for the AI features to be changed. The producer running the call needs to see who asked and whether they want things on or off before answering. Leila is writing that prompt.

Her hook in the Zoom Meeting SDK for Windows is `onAICompanionFeatureSwitchRequested`, which fires when a user has requested to toggle AI Companion features. The partner-built Zoom plugin in Anthropic's knowledge-work-plugins repository shows that its `IAICompanionFeatureSwitchHandler` gives the requester's ID through `GetRequestUserID()` and the direction through `IsTurnOn()`. The answer is `Agree(deleteAssets)` or `Decline()`.

```cpp
void onAICompanionFeatureSwitchRequested(
    IAICompanionFeatureSwitchHandler* handler) override
{
    if (handler) {
        unsigned int requesterId = handler->GetRequestUserID();
        bool isTurningOn = handler->IsTurnOn();

        bool deleteAssets = false;
        handler->Agree(deleteAssets);
        // or handler->Decline();
    }
}
```